# Mistaken assumptions about a refused EFS bucket

Developers who use customer-owned storage in Enterprise Frontier Safeguards (EFS, beta) sometimes misread a refusal when they put a Google Cloud Storage bucket to use in a workspace. Admin API codes below come from `error.details.error_code`.

**"Verification failed, so I'll register a fresh bucket."**
After `storage_verification_failed` on an attach, follow the instructions in `error.details.failed_checks`, and contact your Anthropic account team before registering another bucket. The Claude Console has a matching rule. If you select the **Enterprise Frontier Safeguards** card on the Data retention page, pick the bucket under **Sealed Safety Data storage**, and Anthropic refuses it on save, contact the account team before connecting a different one.

**"`storage_not_attachable` means the bucket is unusable."**
Two causes are fixable by you: the bucket isn't activated, or `external_storage_id` doesn't name External Storage (Anthropic's record of your bucket) in your organization. Activate it or correct the ID and send the request again. Only another reason in the `message` calls for the account team.

**"A failed attach always leaves the workspace half configured."**
With the codes on this page, nothing changes unless the `message` lists saved changes.

**"Every refusal can be solved by editing the request body."**
Some fixes lie elsewhere. `baa_confirmation_required` appears when the organization has a Business Associate Agreement, and it is resolved by turning on EFS in the Claude Console and selecting the protected health information checkbox. `workspace_policy_violation` means the organization's own policy refuses the request, as when it requires Anthropic Human Review, so the policy must be changed first.

**"A bucket fits any workspace in the organization."**
`storage_profile_mismatch` shows otherwise. Bucket and workspace must share a user profile, or both have none, and the `message` says how to proceed.